**Briefing: "Building with Claude in Europe: Agent Fundamentals"**

Anthropic and Mesh-AI present "Building with Claude in Europe: Agent Fundamentals", a webinar that is available on demand. Anthropic's listing describes it as a technical deep-dive into building production-ready AI agents with Claude. The featured speakers are Adriaan Engelbrecht of Applied AI at Anthropic and Steve Bryen, CTO of Mesh-AI.

*Scope.* Three broad aims frame the webinar. It teaches the fundamentals of agentic AI, it explores real-world deployments across European customers, and it shows how to evaluate and deploy agents safely, at scale.

*Concepts.* One part of the material concerns what an agent is. The webinar addresses the difference between workflows and agents and the philosophical foundations of "agency". It also takes up the question of what makes truly agentic systems distinct from traditional automation.

*Practice.* Another part concerns building and testing. The technical fundamentals of agent development are taught through hands-on demos. On evaluation, the webinar offers practical approaches for assessing agentic capabilities and for ensuring that agents meet performance benchmarks. It also covers how viewers can use Claude Agents in production.

The conceptual and practical topics both fall under the webinar's stated aim of production-ready agents: the first set separates agents from workflows and traditional automation, and the second deals with developing, assessing and running agents.